**A mixed test set and no way to tell the outputs apart**

Kenji's evaluation dataset for a Claude API prompt mixes cloud tasks: some need a Python function, others a JSON document or a regex. His grading script guesses the language from keywords in each task description and sometimes runs the wrong check.

In code-based grading, the code grader relies on separate syntax validators for JSON, Python and regex. For it to know which one to use, each test case must specify the expected output format:

```json
{
    "task": "Create a Python function to validate an AWS IAM username",
    "format": "python"
}
```

Kenji doesn't have to label cases by hand. Since a prompt generates his dataset, he adds the `format` field to the example output structure in that dataset generation prompt, and newly generated test cases include the field automatically. His grader then reads the field instead of guessing.